Some setup questions can be settled with a quick tap, while others need the supervising attorney to write something out or upload a file. The role and integration checks in Part 0 are the first kind. The ethical preconditions and Parts 1–5 are the second, most of all Part 4, where seed documents are collected. Claude is instructed to ask such a question and then hold until a response arrives. This pacing rule is part of the cold-start-interview skill of the legal-clinic plugin, found in Anthropic's claude-for-legal repository.